**I'm trying to explain to my dad how careful to be with AI answers, and abstract talk loses him. Is there an everyday comparison I could borrow?**

Try the doctor comparison from the Claude Academy tutorial "Can you trust what AI tells you?" If a doctor recommended eating more carrots, your dad wouldn't question it. If the same doctor proposed surgery, he would probably want a second opinion first. According to the video, trust in AI works the same way: it is turned up or down like a dial and isn't simply switched on or off. The video lasts 5 minutes, so you could also watch it with him.